Choosing the model, writing the system prompt, and listing the available tools are all part of defining an agent in Claude Managed Agents (beta). None of these choices is stored with the per-run object. In field terms, `model`, `system`, and `tools` belong to the agent, which is made once and reused by its ID, while the session, made anew for every run, holds none of them.